**What a second-opinion review costs in Claude Code**

Having Claude Code review a change without the session's history draws on your usage the same way other tasks do, which is a reason to reserve it for work that merits another look. The wait can be as short as seconds or as long as a few minutes. The work happens in the background, and once it is done the list of findings shows up in the conversation. These are the running characteristics of the `/code-review` command.